An in-house lawyer has just heard that the recruiting team is trying software that sorts job applicants' résumés. He has the ai-governance-legal plugin from Anthropic's anthropics/claude-for-legal repository installed and wants to know how to start a review.

He can call the `aia-generation` skill, which runs an AI impact assessment (AIA), with an argument that describes the use case or system:

```
/ai-governance-legal:aia-generation "AI résumé screening for HR"
```

The argument can instead pass a triage result. The skill is also meant to trigger on ordinary requests: "impact assessment for", "assess this AI use case", "run an AIA", "generate an AIA", "we need to document this AI system" or "AI risk assessment for X". It is likewise meant to be used after a use case triage comes back with a conditional result.